`onInMeeting` decides how to begin recording in the Zoom plugin's Windows local recording guide, which says a participant who is not the host needs to request recording permission. It gets the app's own `IUserInfo` with `GetMySelfUser()` and tests `IsHost()`. A host records directly. A non-host calls `canStartRecording()` and, if that fails, waits for the `onRecordPrivilegeChanged` callback.

```cpp
void onInMeeting(IMeetingService* meetingService) {
    initializeRecording(meetingService);
    
    // Check if we're the host
    IUserInfo* myInfo = g_participantsController->GetMySelfUser();
    if (myInfo && myInfo->IsHost()) {
        std::cout << "We are host - can record directly" << std::endl;
        attemptToStartRecording();
    } else {
        std::cout << "Not host - need to request permission" << std::endl;
        if (!canStartRecording()) {
            // Wait for onRecordPrivilegeChanged callback
        }
    }
}
```